Someone who keeps adding parallel Claude Code instances to a job will not run into a fixed maximum, but will see token spending climb linearly with each one. The cause is that each instance keeps a separate context window and uses tokens on its own. Communication, task coordination and the chance of conflicts grow too, and past some point the extra instances stop delivering proportional speed. These are the practical limits on team size in Claude Code agent teams, the experimental feature enabled with `CLAUDE_CODE_EXPERIMENTAL_AGENT_TEAMS=1`, where the added instances are called teammates.